**Do I have to bring both a bucket and a key for Enterprise Frontier Safeguards on Claude Platform on AWS?**

*New to this. I have an S3 bucket ready but no KMS key. Am I blocked?*

You aren't blocked. Enterprise Frontier Safeguards (EFS), which is in beta, needs a storage bucket that you own, but supplying your own encryption key is a choice. If you don't attach a customer-managed key, the workspace falls back to an Anthropic-managed key.

Buckets and keys are both added in the same place. Open the Claude Console, go to the Data retention page (https://platform.claude.com/data-controls/retention), and select **Organization** at the top of the page. Add your bucket there, and add a key only if you want one.